**Questions and answers: filtering InstructionsLoaded hooks in Claude Code**

`InstructionsLoaded` is the Claude Code hook event that fires when an instruction file, such as `CLAUDE.md` or a file matching `.claude/rules/*.md`, is loaded into context.

*What does the matcher compare against?* It runs against `load_reason`, the input field that states why the file was loaded.

*Which values can `load_reason` take?* There are five: `"session_start"`, `"nested_traversal"`, `"path_glob_match"`, `"include"` and `"compact"`.

*How do I react only to files loaded when the session begins?* Set `"matcher": "session_start"`.

*How do I react only to lazy loads?* Join the two reasons with a pipe character: `"matcher": "path_glob_match|nested_traversal"`.

*Why does my hook report the same file a second time in a long session?* Check whether the second entry has `load_reason` set to `"compact"`. Claude Code uses that value when it re-loads instruction files after a compaction event.

*How can the handler tell which file loaded and at what scope?* Along with the common input fields, it receives `file_path` and `memory_type`. The first holds the absolute path of the loaded file, such as `/Users/my-project/CLAUDE.md`. The second holds the scope, which is `"User"`, `"Project"`, `"Local"` or `"Managed"`.

*Can I act on project-scoped files only?* The matcher works on `load_reason`, so test the scope inside the handler. A command hook reads its JSON input from stdin:

```bash
#!/bin/bash

jq -r 'select(.memory_type == "Project") | .file_path' >> ~/project-instructions.log
```